**A Claude Tag session can apparently move around in Slack. Which conversation does the `slack` object on a Compliance API remote session point to?**

For a Claude Tag session (one started in Slack, with `product_surface` set to `claude_tag`), the `slack` object returned by `GET /v1/compliance/apps/sessions/remote` follows an order of preference. First comes the thread, channel or direct message that the session serves now, though the object is null while that is a thread with no first message yet. Otherwise, it names the most recent thread that the session served. Failing that, it names the whole channel that the session was created for.

Direct messages have an exception: a whole direct message is not named once its session stops serving it.